An installed Claude Cowork skill, a reusable playbook Claude follows for a specific kind of work, can be changed by asking Claude. The user provides the correction and asks Claude to update the skill, for example: "Add a step that flags any deal over $100K that slipped two stages — that always matters." Claude makes the update, and the user then has to save the skill to keep the change.